**Quicker replies for time-sensitive Slack threads**

During a live alert, a quick answer from Claude in Slack can matter more than what the answer costs. A thread in that position can get speedier output by accepting a higher price for each token. Claude Tag (Team and Enterprise plans) calls this fast mode, a feature identical to fast mode in Claude Code, and it becomes usable once an Owner has allowed it for the organization.